`server_tool_results`, found under `tools.agent_toolset_20260401.configs.web_fetch.url_sources`, is a read-only attribute of the Anthropic Terraform provider's `anthropic_beta_bedrock_agent` data source, which represents a Managed Agents agent on Amazon Bedrock. It states which of the web_search and web_fetch tools' results contribute URLs that may be fetched. A null value means the attribute was not set, which allows the results of both tools.